**I've been burned before by scaffolding that relies on stale knowledge. Does the agent-sdk-dev plugin's `/new-sdk-app` just generate Claude Agent SDK code from Claude's memory?**

No. The command, from Anthropic's claude-plugins-official repository, instructs Claude to review the official documentation with WebFetch before starting, so that its guidance is accurate and up to date. Reading begins with the overview at https://docs.claude.com/en/api/agent-sdk/overview. The SDK reference for your language comes next: https://docs.claude.com/en/api/agent-sdk/typescript for TypeScript, or https://docs.claude.com/en/api/agent-sdk/python for Python.

After those, Claude is told to read the relevant guides that the overview mentions, such as Streaming vs Single Mode, Permissions, Custom Tools, MCP integration, Subagents and Sessions, along with any other guide that fits your needs.